`by_plugin` is a value of `installationPreference` in the Claude Desktop managed configuration key `allowedPluginMarketplaces`, added in v20.3155.1 (2026-12-24). With it, the `plugins` field sets a level for each plugin, and `*` covers all the others. The release carried three warnings. All devices should be updated first, because an older version adds no plugins from such an entry and keeps those it has. Claude Code in a terminal didn't read such an entry yet. In a Claude apps gateway's `gateway.yaml`, `by_plugin` was not to be used yet, because the gateway wouldn't start.